**Q: Do I send the PDF to Claude in one message and then my question in a second message? That's how I pictured it working with the API.**

One user message can carry both. With the Claude API, the message holds a list of content blocks: first the document block containing the PDF, then a text block with the instruction. In Python, where `file_bytes` is the base64-encoded PDF as a string, the list looks like this:

```python
[
    {
        "type": "document",
        "source": {
            "type": "base64",
            "media_type": "application/pdf",
            "data": file_bytes,
        },
    },
    {"type": "text", "text": "Summarize the document in one sentence"},
]
```

Use that list as the content of a single user message, and change the `"text"` value to whatever you want to ask about the file.